**Writing test fixtures for an organization where nobody has attested to anything. What should the Compliance API Security posture controls look like?**

Set `attestation` to `null` throughout, then pick `status` and `rating` by the kind of control and the outcome of its check:

| Control | `status` | `rating` |
| --- | --- | --- |
| Automatic, check passes | `passed`, `matches_profile`, or `exceeds_baseline` | `passed` |
| Automatic, check fails | `failed` or `review` | `failed` |
| Manual | `not_attested` | `not_attested` |
| Manual, nobody can attest | `attestation_not_enabled` | `not_attested` |

Automatic controls are rated by their check, so the lack of an attestation does not give them `not_attested`. Information-only controls are `descriptive`, and `not_applicable` or `not_evaluated` can appear on any kind, so include a few of those as well.